Claude Docs builds an onboarding guide in an example on Anthropic's Artifacts page. The guide draws on a benefits deck and process docs that are already in the user's Google Drive. When the benefits deck changes, the user asks Claude to update the guide, and everyone keeps the same link.